**What is Rogo? I saw it come up in connection with Claude.**

Rogo is a finance research platform powered by Claude, and it is listed on the Claude Marketplace. The listing describes Rogo as a thought partner designed specifically for finance and available via Claude. Its tagline reads "Work with an analyst who already knows the deal." The work described for Rogo covers four areas: building presentations, developing financial models, researching companies and industries, and preparing for critical decisions such as meetings and deal work.